**`send_x_api_key`: an `auth` function for the Python SDK**

`send_x_api_key` below moves the Claude API key from `Authorization` back to `X-Api-Key`, for a proxy that reads the old header. It is needed with the `anthropic` Python package 2.0.0 (API version `2026-10-21`), which sends `Authorization: Bearer <key>`. As the HTTP client's `auth` function, it runs on every request, retries included.

```python
import httpx2
from anthropic import Anthropic, DefaultHttpxClient


def send_x_api_key(request: httpx2.Request) -> httpx2.Request:
    if request.headers.get("Authorization") == f"Bearer {api_key}":
        del request.headers["Authorization"]
        request.headers["X-Api-Key"] = api_key
    return request


client = Anthropic(api_key=api_key, http_client=DefaultHttpxClient(auth=send_x_api_key))
```

`AsyncAnthropic` accepts the same function through `http_client=DefaultAsyncHttpxClient(auth=send_x_api_key)`.